Amara is building a dashboard for a logistics dispatch team. The video call should appear in one particular box on the page, in US English, with a resizable video area. She wants a working set of startup options to begin from.

The `zoom-meeting-sdk-web` skill in the partner-built Zoom plugin gives one in its example for Component View, the embeddable option of the Zoom Meeting SDK for Web:

```ts
await client.init({
  zoomAppRoot: document.getElementById('meetingSDKElement')!,
  language: 'en-US',
  patchJsMedia: true,
  leaveOnPageUnload: true,
  customize: {
    video: { isResizable: true, popper: { disableDraggable: false } },
  },
});
```

`zoomAppRoot` is the DOM element that hosts the meeting, so Amara points it at her box. The example sets `language` to `'en-US'` and turns on `patchJsMedia` and `leaveOnPageUnload`. Under `customize.video`, it sets `isResizable: true` and `popper: { disableDraggable: false }`.